**Do I need to redefine my agent every time I start a Claude Managed Agents session? I've been assuming each run needs a fresh one.**

You can reuse the agent you already made. A session binds an agent to an environment (the container template) and any mounted files, and passing the agent's `id` and `version` points it at an existing versioned agent. In the Python SDK, given an `env`, an `agent`, and an uploaded file `dataset`:

```python
session = client.beta.sessions.create(
    environment_id=env.id,
    agent={"type": "agent", "id": agent.id, "version": agent.version},
    resources=[
        {
            "type": "file",
            "file_id": dataset.id,
            "mount_path": "/mnt/session/uploads/sales_data.csv",
        }
    ],
    title="Sales analysis",
)
```

Create the agent and environment once and use them across runs. The session is the piece you create anew for each conversation.